OpenRush, a plugin in the Claude marketplace, is meant to be connected to Claude for search work. According to its listing, the connection lets a user do four things: research keywords, analyze competitors, check live Google search results, and track their own search traffic and ad spend. The plugin is categorized by its description as a tool for SEO (search engine optimization) and competitor analysis.